**Ruby newcomer here. A snippet I found compares `event.type` to a constant nested under `Anthropic::Beta::Sessions`, but my Anthropic SDK v2 doesn't have it. What do people write now?**

They write a symbol. Ruby SDK v2, for Claude API version 2026-10-21, removes enum constants for required fields that can hold only one value, such as `Anthropic::Beta::Sessions::BetaManagedAgentsTextBlock::Type::TEXT`. Nearly all were the `type` of a Managed Agents class under `Anthropic::Beta`. Replace each removed constant with its symbol:

```ruby
# Before
event.type == Anthropic::Beta::Sessions::BetaManagedAgentsAgentMessageEvent::Type::AGENT_MESSAGE

# After
event.type == :"agent.message"
```

You will still see enums on optional fields. The `type` of `Anthropic::Beta::BetaManagedAgentsGlobToolConfigParams` is one that keeps its enum.